**The existing user profile is the one to relink**

The existing user profile (`uprof_…`) is what you reuse when a Linked billing customer's connection has already ended and the Claude Console shows **Unlinked**. Send the customer to approve your app again with that profile. No unlink step comes first, because no active connection is left to end. Creating a new profile would split the customer's usage history. Linked billing is part of Claude Platform OAuth, a beta service.